**A key I never made is showing up in `api_key_id`, tied to one of our engineers who uses Claude Code. Where did it come from, and does it hide who spent the tokens?**

Claude Code can create an API key when a member signs in with their Claude Console account. That key lives in the Claude Code workspace, and the Usage and Cost Analytics API (beta) reports its ID in `api_key_id`.

Attribution isn't lost. The `actor`, the identity a request is attributed to, is the member no matter which sign-in method they used. If the engineer signs in without an API key instead, `api_key_id` is `null` and the actor is still that person. Grouping by `actor` thus covers both sign-in paths.